**Why a payment request may never reach the approver**

A reviewer can end up waiting for a payment request that a Claude agent has been told not to submit. This happens when the agent's sole payment tool is the one that pauses for human sign-off: calling it is the only way to surface the request, but the system prompt says never to initiate a payment. Resolve it by giving Claude a second tool that merely queues or requests the payment, or by switching to the setup for agents that are meant to pay. The instruction causing the standoff comes from Anthropic's "Payments, account numbers, and financial records" block.